`node.k8s.io/v1` is the `apiVersion` of the RuntimeClass that runs self-hosted Claude Managed Agents sandboxes under `runc`, the standard container runtime. A RuntimeClass is the Kubernetes object that selects the runtime and nodes for sandbox pods. The definition begins this way, with `runc` as both name and handler:

```yaml
apiVersion: node.k8s.io/v1
kind: RuntimeClass
metadata:
  name: runc
handler: runc
```

A `scheduling` block must follow, or sandboxes can run beside other workloads. You create the class yourself: save the full definition as `runc.yaml`, then run `kubectl apply -f runc.yaml`.